Unfiltered reads of Claude Platform's Usage and Cost Analytics API describe an entire organization, with Claude Code and Console use included, and not a single application. The measured footprint should therefore be checked against the application's code for the same models and a believable order of magnitude. If the check fails, reconcile the report with an estimate made from the code, and narrow both the `/usage` and `/cost` reads using `products[]`, plus `api_key_ids[]` or `workspace_ids[]` where projects are separated by key or workspace.